StockPilot is the inventory-management agent at the center of "Compose multi-agent systems with Skills and MCP", Workshop W5 of Anthropic's Code with Claude 2026. The materials live in the `agent-decomposition/` folder of the GitHub repository anthropics/cwc-workshops. The workshop checks the agent with 12 eval tasks, nine labeled R1 through R9 and three labeled F1 through F3. Every task is paired with a business outcome at stake, such as whether a promotion gets under-stocked or whether a buyer can trust a recommendation.